The ordering assistant for a chain of bakeries assembles each Claude request in whatever order the code fetches things: today's customer note, then the allergen background, then brand-voice rules. Bills are higher than the owner hoped, and nobody has measured how much input gets reused.

Claude prompt caching works on the opening portion of a prompt, so layout matters. Good candidates for caching are stable and reusable: system instructions, background information, large contexts and frequently used tool definitions. They perform best at the beginning of the prompt. The developer should move the brand-voice rules and allergen background to the front and put the customer note after them.

After the change, it pays to analyze cache hit rates regularly. Each Messages API response's `usage` reports `cache_read_input_tokens` (tokens read from the cache) and `cache_creation_input_tokens` (tokens written to it). Persistently low reads are a reason to adjust the strategy.